A video-subtitle company has parallel Claude workers saving results with a plain read, update and overwrite of one JSON file. Entries vanish when two workers finish together, and an interrupted write leaves half a file. The `journaled(prompt, compute)` helper in Anthropic's orchestration mode example (Python), which records subagent results so reruns can resume, addresses both problems:

```python
_journal_lock = threading.Lock()

with _journal_lock:  # fan-out writes from many threads
    journal = _load_journal()
    journal[key] = result
    temp = f"{JOURNAL_PATH}.tmp"
    with open(temp, "w") as file:
        json.dump(journal, file)
    os.replace(temp, JOURNAL_PATH)  # atomic on POSIX and Windows
```

The `threading.Lock` is needed because the fan-out writes from many threads; the journal is reloaded inside the lock before the new entry is added. Data goes first to a `.tmp` file, and `os.replace` swaps it in atomically on both POSIX and Windows. `key` is the prompt's SHA-256 hash.